`fingerprint` is a read-only String attribute of the `anthropic_beta_tunnel_certificate` data source in the Anthropic Terraform provider, which represents a CA certificate attached to a tunnel. Its value is the SHA-256 fingerprint of the certificate's DER encoding, written as lowercase hex. The following configuration outputs it:

```hcl
data "anthropic_beta_tunnel_certificate" "example" {
  certificate_id = "tcrt_..."
  tunnel_id      = "tnl_..."
}

output "fingerprint" {
  value = data.anthropic_beta_tunnel_certificate.example.fingerprint
}
```